A nightly batch script for an online shop starts an agent on catalog cleanup, exits, and runs again later to see how grading went. Holding a connection open in between doesn't fit this design.

Claude Managed Agents (beta, header `managed-agents-2026-04-01`) offers two ways to check an outcome, the target result a grader scores against a rubric. One is listening on the event stream for `span.outcome_evaluation_end`. The other suits this script: poll `GET /v1/sessions/{session_id}` and read `outcome_evaluations[].result`. In the Python SDK:

```python
session = client.beta.sessions.retrieve(session.id)

for outcome in session.outcome_evaluations:
    print(f"{outcome.outcome_id}: {outcome.result}")
    # outc_01a...: satisfied
```

Until an evaluation completes, `result` reads `pending`, `running` or `evaluating`. The script treats those three values as unfinished and checks again on its next run.